A staff engineer has a list of rewrites that everyone likes and nobody will give weeks to. Cursor's team had shelved such projects too. In Anthropic's July 2026 customer story, Cursor engineer Nate Schmidt says Claude Fable 5 let the team take them up, because the model can carry enough of the skeleton. "It lowers the activation energy to work on these types of tasks," he says. "It lets us move in search of a global optimum rather than a local one." Coordination changed as well. Cursor runs lean, with intense individual ownership and few standups. Before touching shared code, Schmidt has an agent read his teammate's recent commits and flag conflicts, so neither has to stop working to check in.